**Four assumptions about dynamic workflows that don't hold**

Dynamic workflows let an agent in Claude Managed Agents (beta, header `managed-agents-2026-04-01`) write a workflow and start a run that spreads work across many agents. The setting is the `workflows` member of the agent's `multiagent_20261001` block. Developers coming from other APIs tend to bring these assumptions with them.

*"Sending `null` removes the feature."* In `agents.update()`, `null` means "go back to the default," and the default for `workflows` is enabled. An update with `workflows: null` leaves workflows on. This `multiagent` value turns them off, and they stay off until another update enables them:

```json
{"type": "multiagent_20261001", "workflows": {"type": "disabled"}}
```

*"A missing key and a `null` key are equivalent."* When a `multiagent_20261001` block is merged into a stored block of the same type, a key left out keeps what was stored. A key set to `null` is reset, along with every key nested under it. Lists behave differently again: sending a `predefined_agents` list overwrites the stored list, so a one-item list leaves exactly one item.

*"Changing the agent changes its live sessions."* A session takes its copy of the workflows setting at the moment it is created. Disabling workflows at noon has no effect on a session created that morning, and enabling them doesn't reach that session either.

*"I can register a webhook for the end of a run."* The `workflow_run.*` events have no webhooks. To learn that `workflow_run.status_ended` has arrived, a client reads the stream of the session's primary thread or lists the session's events.